Not every model change is requested by the application. Another provider's model can take a turn, a refusal can lead to a fallback, and routers or server-side fallbacks can choose a different Claude model. Each time, the full conversation still goes to the Claude API, where preserved thinking determines which thinking blocks (earlier reasoning) are usable. One kind of turn is a special case, with a separate rule on which blocks to leave out: a turn containing a `fallback` block.